**Q: How do I get Claude to match a design mock? And is it a bad sign if the first attempt is off?**

It isn't. For UI work, two or three rounds is normal, and the result should improve with each one.

Claude Academy's AI-native SDLC playbook closes the feedback loop, Claude's way of checking its own work, with a visual check. Give Claude a browser tool or a screenshot tool so it can see what it built, give it the mock, and let it iterate. Each round follows the same cycle: Claude implements the change, takes a screenshot, compares that screenshot with the mock, and adjusts the code.